Clearing is what ends a turn-scoped system message, the Claude Messages API beta (header `mid-conversation-system-clear-at-2026-08-21`) in which a `role: "system"` message has `clear_at: "next_user_message"`. The trigger is any `role: "user"` message located later in `messages`. A user message that holds nothing but `tool_result` blocks triggers it too. Starting with the first request that contains such a user message, and on all later ones, the system message remains in the array, sends no text to the model and costs no input tokens.